A retailer's inventory assistant depends on a Claude Enterprise MCP tunnel that was installed under the name `inventory-tunnel` and is deployed with Kustomize. The engineer repairing it sees commands that mention a different name and finds no steps written for her tool.

The setup repair steps for Claude Enterprise MCP tunnels follow four defaults, unless a step says otherwise:

- Helm commands use `values.yaml` and the name `mcp-tunnel`.
- Docker Compose commands run in the install's deployment directory.
- An install with another install name uses that name in place of `mcp-tunnel` in each step and command, including those on linked pages.
- Argo CD and `kubectl apply` installs, including Kustomize, follow the Helm instructions wherever their tool has none of its own.

She therefore reads the Helm instructions where Kustomize isn't covered and types `inventory-tunnel` wherever `mcp-tunnel` appears.